A sports-statistics site has 14 saved specialist agents for live questions and 12 others for large end-of-season batch jobs. Its developer read about a limit of 20 and began merging specialists to get 26 under the cap.

No merging is needed. In Claude Managed Agents (beta), the cap of 20 unique agents counts per list. `subagents.predefined_agents`, for agents that the lead delegates to itself, holds up to 20. `workflows.predefined_agents`, for agents used by background workflow runs, separately holds up to 20. The 14 fit in the first list and the 12 in the second.

The cap also counts unique agents, not copies. One match-summary subagent takes one slot, and the lead agent can call several copies of it, within the session's thread limit. Both lists require the `multiagent_20261001` type, which Amazon Bedrock does not support.